The Workload identity page of the Claude Console, found at `platform.claude.com/keys/workload-identity`, is where Workload Identity Federation (WIF) for Google Cloud gets configured. WIF lets a workload trade its Google-signed identity token for a short-lived Claude API access token. Clicking **Connect workload** and then the **Google Cloud** tile opens a wizard, which registers the federation issuer, creates the Anthropic service account and creates the federation rule. The Admin API accepts the same values as an alternative to the wizard. Users of Claude Models on Google Cloud (Anthropic managed) can skip this setup and authenticate with Google Cloud credentials.